**How to Look Up an Environment by ID Directly on the Claude API**

Use these steps when you know an environment's ID and want its details from `api.anthropic.com`. The call goes to Get Environment, a beta endpoint of the Claude API that returns one specific environment.

**1. Store the ID.** The route `/v1/environments/{environment_id}` needs a single value in its path, the string `environment_id`. Put it in a shell variable:

```bash
ENVIRONMENT_ID=env_011CZkZ9X2dpNyB7HsEFoRfW
```

**2. Make your API key available.** The request below reads it from `ANTHROPIC_API_KEY` and sends it as a bearer token in the `Authorization` header.

**3. Send the GET request.**

```bash
curl https://api.anthropic.com/v1/environments/$ENVIRONMENT_ID \
    -H 'anthropic-version: 2026-10-21' \
    -H 'anthropic-beta: managed-agents-2026-04-01' \
    -H "Authorization: Bearer $ANTHROPIC_API_KEY"
```

**4. Know which headers the endpoint lists.** There are three, and each is marked optional:

- `anthropic-version` takes a string.
- `anthropic-beta` takes an array of AnthropicBeta values.
- `anthropic-workspace-id` takes a string.

The command in step 3 sets the first two and omits `anthropic-workspace-id`. Although both are optional in the header list, `anthropic-version: 2026-10-21` and `anthropic-beta: managed-agents-2026-04-01` appear in each of Anthropic's example requests for this endpoint, whether the call goes straight to the Anthropic API, through Claude Platform on AWS, or through Google Cloud (Anthropic managed). Copying both values keeps your request aligned with those examples.

**5. Read the result.** A 200 status comes with a JSON body describing the environment you asked for.